# Worked example: a quote-first Claude prompt for an acquisition report

An advisory team wants Claude to assess the integration risks described in a report on ExampleCorp's potential acquisition of AcmeCo. The team's worry is hallucination: generated text that is factually incorrect or inconsistent with the context, which even advanced models like Claude can sometimes produce.

The report is longer than 20k tokens, so it falls in the range where Claude should pull word-for-word quotes ahead of the actual task. Doing so grounds the response in the report's own language. The team writes the following prompt, with `{{REPORT}}` as the placeholder for the document:

```text
As our M&A advisor, analyze this report on the potential acquisition of AcmeCo by ExampleCorp.

<report>
{{REPORT}}
</report>

1. Extract exact quotes from the report that are most relevant to integration risks. If you can't find relevant quotes, state "No relevant quotes found."

2. Use the quotes to analyze the integration risks, referencing the quotes by number. Only base your analysis on the extracted quotes.

If you're unsure about any aspect or if the report lacks necessary information, say "I don't have enough information to confidently assess this."
```

XML tags enclose the document. The first numbered instruction gathers evidence and supplies a phrase for the case where none exists. The second confines the analysis to that evidence and makes each point refer to a quote number. The closing sentence grants explicit permission to admit uncertainty, which can sharply reduce false information.

An acquisition is a high-stakes decision, so the team validates the critical findings before acting on them. Prompting of this kind reduces hallucinations significantly but doesn't eliminate them entirely.